Two managers at a publishing startup disagree. One insists that somebody set the company's Claude plan to end, and the other says the decision was undone days later. Their controller, Yuki, has to settle it before the next forecast.

Both events have their own type in the Claude Compliance API activity feed. `subscription_cancellation_scheduled` records that a subscription cancellation was scheduled for the end of the billing period. `subscription_resumed` records that a scheduled cancellation was reversed. Yuki can ask for the pair in one request:

```
GET /v1/compliance/activities?activity_types[]=subscription_cancellation_scheduled&activity_types[]=subscription_resumed
```

She then compares the activities by their optional `created_at` values and looks at each `actor`. A `subscription_resumed` activity that follows a `subscription_cancellation_scheduled` activity shows that both managers were describing real events.